Custom UI features for a specific platform wait until the basics match everywhere. A team building an embedded Zoom meeting feature for Android, iOS, macOS and Unreal first checks the default UI join/start baseline on every platform, and it adds custom UI only once those baselines are at parity. This ordering forms steps two and three of "Native Meeting SDK Multi-Platform Delivery," a use case in the partner-built Zoom plugin for Claude.